Ivan, a site reliability engineer, wrote a script that posts "now blocking" whenever a new deny policy for outbound session traffic appears. Colleagues complain that some of the announced blocks never block anything.

The script reads only half of the Compliance API's `ccr_agent_proxy_rule_created` activity, which records a new agent proxy rule, a rule that decides what happens to matching outbound requests from a session. The `action` field says what the rule does with a matching request: `"allow"`, `"deny"`, `"require_approval"` or `"unspecified"`. The separate `mode` field says whether the rule is active: `"enforce"` means enforced, `"shadow"` means only observed, `"disabled"` means switched off, and `"unspecified"` is also possible.

A rule with `action` set to `"deny"` and `mode` set to `"shadow"` is only observed. Ivan should announce a block when he sees `"deny"` together with `"enforce"`.